**Q: As far as I know, built-in slash commands in Claude Code only run when a human types them. Claude can't trigger `/review` itself, right?**

That belief is out of date. Claude Code 2.1.108, released April 14, 2026, changed this so that the model could discover and invoke built-in slash commands on its own. The commands named as examples were `/init`, `/review`, and `/security-review`.

The mechanism is Claude Code's Skill tool: the model finds these built-in commands and calls them through that tool. So if you see `/review` or `/security-review` invoked via the Skill tool in a session without your typing it, that is the behavior introduced in 2.1.108.